An energy company's alerting script pages the on-call engineer when a Claude plugin is flagged for exposing passwords or tokens. It works on one developer's machine. A colleague's copy never fires, although both read the same organization.

One cause to check is a beta on the request. In the Plugins API for Claude Enterprise organizations, `content_scan.reason` names the main concern when a plugin's scan assessment is `warn` or `fail`. These values are written with underscores, as in `credential_exposure`. A request that sends the `ce-plugins-2026-09-01` beta gets the same values with hyphens in place of underscores, so that concern arrives as `credential-exposure`. An exact comparison against the underscore spelling then fails.

In Python, the script can accept both forms by normalizing a non-null `reason` string before comparing:

```python
if reason.replace("-", "_") == "credential_exposure":
    print("credential concern")
```